**`parameters_varied`**

`parameters_varied` is a required field in the header of the variant manifest, the contract that `design-space-explore` emits and `trade-study-report` consumes in Anthropic's claude-for-manufacturing plugin. Its value is a list of objects, one per parameter. Each object gives the parameter's name, its unit, its range, and either a step or a sampling strategy.

```yaml
parameters_varied:
  - { name: wall_thickness, unit: mm, range: [3.0, 5.0], step: 0.5 }
  - { name: rib_count, unit: count, range: [2, 4], step: 1 }
```